# The Tunnels API and its Get Tunnel endpoint

The Claude API has a group of endpoints called the Tunnels API, which deals with MCP tunnels. One of them, Get Tunnel, answers a narrow need: a caller already knows the ID of a tunnel and wants that one tunnel's record. The request is `GET /v1/tunnels/{tunnel_id}`, and the result is a `BetaTunnel` object, the API's representation of an MCP tunnel.

Three conditions surround this endpoint.

**It is a research preview.** The Tunnels API has research preview status and may change without a deprecation period. Code written against Get Tunnel today cannot count on a notice period before the endpoint changes.

**It is opened by a beta header.** Each request has to send `anthropic-beta: mcp-tunnels-2026-06-22`. The requirement belongs to the Tunnels API as a whole, so Get Tunnel shares it.

**It has a predecessor.** The Admin API has tunnel endpoints at `/v1/organizations/tunnels`. The Tunnels API supersedes those, and they remain available during a migration window. For that period, two sets of tunnel paths exist side by side:

| Path | Belongs to | Status |
|---|---|---|
| `/v1/tunnels/{tunnel_id}` | Tunnels API | Research preview, may change without a deprecation period |
| `/v1/organizations/tunnels` | Admin API | Superseded, available during a migration window |

The `organizations` segment is a quick way to tell the two apart when reading existing code: a path that contains it points at the superseded Admin API endpoints, while Get Tunnel sits directly under `/v1/tunnels`.